**Timeout for injected commands in Claude Code skills**

An injected command, a `` !`<command>` `` placeholder in a Claude Code skill, runs under the Bash tool's default 2-minute timeout. What happens at the limit depends on the command. If the Bash tool moves it to the background, the skill still renders, and the injected text reports the move and names the background task and the file collecting the output. If it's a command the Bash tool never auto-backgrounds, Claude Code kills it, and that failure aborts the invocation. The PowerShell tool applies the same timeout, backgrounding and output-ceiling behavior.